A trust-and-safety lead at a secondhand goods site wants an example of seller rules that weigh several things about a listing, not only its wording. The sample Northwind Marketplace listing policy, a fictional document in the content moderation recipe of Anthropic's claude-cookbooks repository, is one. It is plain English, in numbered clauses under four headings: prohibited claims, off-platform activity, counterfeit risk, and regional and seller rules.

Its clauses depend on listing text, price, product category, seller status and region. Under 2.2, asking buyers to pay outside the marketplace is rejected outright. Clause 3.1 flags a luxury-brand listing priced under $100 for counterfeit review, and rejects it instead if it also asserts authenticity. Clause 4.1 bars blades and tools from new sellers, and from every seller in the EU marketplace. Clause 4.2 flags new sellers' electronics priced above $500 for review before publication.